The Comment tag of the Zoom Tasks API holds three operations for the comments on a task. In the inventory kept by the partner-built Zoom plugin in Anthropic's knowledge-work-plugins repository, GET gets a task's comments, POST adds a comment, and DELETE deletes the comment named by `{commentId}`. Their paths and OpenAPI operation IDs are:

```
GET    /tasks/items/{taskId}/comments               GetAV1TasksComment
POST   /tasks/items/{taskId}/comments               addComment
DELETE /tasks/items/{taskId}/comments/{commentId}   DeleteTaskComment
```